`markitdown` is the tool that Anthropic's xlsx skill (in the anthropics/skills repository) names for a quick look at a spreadsheet:

```bash
markitdown file.xlsx
```

According to the skill, the output carries a `## SheetName` heading for each sheet, and the command reads `.xlsm` files as well. It shows no cell coordinates, however, and for that reason the skill warns Claude against planning edits from what it prints.